**Q: What should I expect to find in the proof.md that /math-proof:siege hands back at the end?**

The FINALIZE BRIEF of the math-proof plugin's siege skill sets the layout. The final `proof.md` must state the problem's answer and give the complete argument. A short section titled "Status" follows, saying plainly whether the main claim is fully proved and listing anything that remains a gap. A short section titled "Other routes" covers anything else worth recording. The brief tells the judge, the sub-agent that writes the document, to be honest about whatever is still unproved, and gives its reason in these words: "a clearly-marked gap is worth more than a papered-over one."